**Error `-32602` from `skills/get`**

`-32602` (Invalid params) is the error returned in the Model Context Protocol (MCP) Skills extension when `skills/get` is called with an unknown skill URI. It stops loading. An unknown skill is different from an unlisted one: a skill absent from `skills/list` may still exist on the server, and a known URI can be loaded without any listing.